A security team doing defensive cybersecurity work, already familiar with what Claude Fable 5 costs and what its limits are, would find the same numbers on a second Anthropic model intended for that kind of workflow. That model is a separate offering, and it is closed to organizations that have not passed one of Anthropic's verification programs, such as the Cyber Verification Program. Its name is Claude Mythos 5, and neither its specifications nor its prices differ from those of Claude Fable 5.